Calling Claude Mythos models on Microsoft Foundry narrows the choice of credential: use Microsoft Entra ID tokens for them. Foundry's other method relies on a secret copied from the Foundry portal, which you hand to the Anthropic SDK or place in a request header named `api-key` or `x-api-key`. That method is API key authentication. The address does not depend on the credential, as both go to `https://{resource}.services.ai.azure.com/anthropic/v1/*` with your resource name filled in.